An investor relations associate produces the same quarterly update again and again. She would like to teach Claude her format, but she doesn't program and assumes that rules her out.

It doesn't. Skills, the reusable workflows that teach Claude to do a task repeatably, can be built by firms themselves, and simple skills are written in Markdown with no code. More advanced ones can include executable scripts.

Anthropic's guide "Claude for the financial industry" also notes that Anthropic has pre-built skills for PDF, Word, Excel and PowerPoint creation. Whether her own skill is simple or scripted, it can be uploaded in three places: Claude.ai settings, via the customize tab in both web and desktop; Claude Code; or the API.